Before touching the prompt of a Claude-powered food-truck ordering bot, a developer plans a quick trial on ten orders to see roughly where things stand. A rough sample is too little, because later results have to be compared with this starting point.

Eval hill-climbing begins with a baseline: the unmodified app run across the full eval set at the chosen rep count, meaning the number of repeats per prompt. The results go into `baseline/` and `_state.json`. Stored with them is an environment fingerprint, a description of the conditions of the run:

- repo commit
- lockfile hash
- local patches or stubs
- disabled tools
- model id

If the bot's payment call is stubbed, the fingerprint notes it. When cost matters and the chosen reps and split would exceed the agreed ceiling, that is raised with the user before this run.